Access Transparency's transparency log, currently in beta, makes the record of human access by Anthropic personnel tamper-evident. The log is append-only and signed, and each Access Transparency event recorded after the log's creation is committed to it. An organization checks the log's inclusion proofs and consistency proofs on its own infrastructure, independently of Anthropic's serving systems, to tell whether its record has been altered.